**Struct or builder: describing a new Claude thread in a typed language**

To hold a long Claude conversation on a message thread (beta), so each request uploads only fresh messages, typed-language code first describes the thread's settings. A Java 3.2.0+ project assembles them with a builder and passes the result to `thread(...)`. A Go v2.2.0+ project fills in `anthropic.BetaMessageThreadCreateParams` for `NewThread`, with a separate type for each turn.

```java
client.beta().messages().thread(ThreadCreateParams.builder()...build())
thread.send("...")
```

```go
client.Beta.Messages.NewThread(anthropic.BetaMessageThreadCreateParams{...})
thread.Send(ctx, anthropic.BetaMessageThreadSendParams{...})
```